**I'm faking a Claude stream for unit tests. Which events should my fixture emit, and how is each one laid out?**

Mirror Anthropic's example Server-Sent Events (SSE) stream from the Claude Messages API, which shows six event types in this sequence:

1. `message_start`
2. `content_block_start`
3. `content_block_delta`
4. `content_block_stop`
5. `message_delta`
6. `message_stop`

Every event takes two lines. An `event:` line gives the name, and a `data:` line carries JSON whose `type` field repeats that name. Here are two consecutive events as they appear in the example:

```
event: content_block_stop
data: {"type":"content_block_stop","index":0}

event: message_delta
data: {"type":"message_delta","delta":{"stop_reason":"end_turn"},"usage":{"output_tokens":12}}
```

Real streams of this kind come from requests that set `"stream": true`.